**Q: I'm new to the Anthropic Terraform provider. How do I get a list of the memories in a memory store, and what is the minimum I have to supply?**

Use the `anthropic_beta_bedrock_memories` data source, which lists memories from a memory store. It belongs to the Anthropic Terraform provider, `anthropics/anthropic`, which is in public beta, so breaking changes may require updates to your configuration. Exactly one argument is required: `memory_store_id`, a string holding the ID of the store you want to list from. Store IDs take the form `memstore_...`.

```hcl
data "anthropic_beta_bedrock_memories" "all" {
  memory_store_id = "memstore_..."
}
```

Replace the placeholder with your store's real ID. Every other argument of this data source is optional.